**The personal account after "Bring what you can"**

"Bring what you can," the option that moves personal data into the organization's workspace during a Claude Enterprise domain claim, ends with the personal account closing. The account is deleted along with anything that didn't move, per Anthropic's data retention practices, and this can't be undone. Whatever did move remains in the organization's workspace. Timing differs for people who subscribed through the Apple App Store: their personal account closes a few weeks after the move and is deleted after that.